**Two `thinking` types that Claude Opus 5.6 rejects: `between_tools` and `enabled`**

`"between_tools"` and `"enabled"` are values of the `thinking` type in the Claude Messages API, and `claude-opus-5-6` answers each one with a 400 error. The first comes from Claude Sonnet 5.5 code, where it turns off up-front thinking. The second, paired with `budget_tokens`, comes from code for Claude Opus 4.6, 4.5 or 4.1. One replacement covers both: adaptive thinking, plus an effort level in `output_config.effort`.

```json
{
  "model": "claude-opus-5-6",
  "max_tokens": 16000,
  "thinking": { "type": "adaptive" },
  "output_config": { "effort": "medium" },
  "messages": [{ "role": "user", "content": "..." }]
}
```